An IT administrator at an engineering company rolled out cost labels in Claude Desktop on 3P. On some laptops the labels work for projects but never appear on chats, and the gateway sees no label on those users' requests.

The likely cause is the app version. Usage tags (beta), the labels that administrators define and users fill in to track cost, need Claude Desktop 18.57950.1 or later. Three parts need 19.28495.1 or later:

- tags on chats, sessions, and scheduled tasks
- tags on Code sessions over SSH or in WSL
- the `header` field, which sends a tag's value to the model provider

Earlier versions ignore both `chatsAndSessions`, the field that allows tags outside projects, and `header`. Updating the affected laptops to Claude Desktop 19.28495.1 or later lets those fields take effect.